**Why a Claude Managed Agents session pauses after a custom-tool call**

When an agent on Claude Managed Agents stops making progress right after it calls one of your custom tools, it is waiting for your application. The session has gone idle and does not continue until it gets an answer. The stream signals this pause with `session.status_idle`, whose `stop_reason.type` reads `"requires_action"`. The details of the request, namely which tool (`name`), which arguments (`input`) and which identifier (`id`), arrived earlier in an `agent.custom_tool_use` event. This Python SDK check detects the pause for a stream event `ev`:

```python
if ev.type == "session.status_idle":
    stop = getattr(ev, "stop_reason", None)
    waiting = stop is not None and stop.type == "requires_action"
```